**Worked example: reading up before a move from Claude Sonnet 5.5 to Claude Sonnet 5.6**

A developer maintains a support assistant that calls Claude Sonnet 5.5 through the Messages API, and she has been asked to plan its switch to Claude Sonnet 5.6. Her planning ticket has three open items, and each one leads to a separate Anthropic page.

The first item reads, "What is different from the model we run today?" Because her starting point is Claude Sonnet 5.5, the page titled "What's new in Claude Sonnet 5.6" matches her case exactly: it describes the changes measured against Claude Sonnet 5.5. She finds it at https://platform.claude.com/docs/en/models/sonnet-5-6/whats-new-sonnet-5-6.

Her second item concerns the assistant's system prompt, the standing instructions sent with its requests. Reviewing prompts is a step in the migration checklist for every starting model. For advice on which edits to make, she turns to the dedicated guide "Prompting Claude Sonnet 5.6", located at https://platform.claude.com/docs/en/build-with-claude/prompt-engineering/prompting-claude-sonnet-5-6. Since she is migrating from Claude Sonnet 5.5, she notes that any migration step that changes the system prompt or tools should be applied in new conversations.

The last item asks for hard figures for the configuration and the budget. Prices, limits and model IDs for Claude Sonnet 5.6 are collected at https://platform.claude.com/docs/en/models/sonnet-5-6/overview, so she links that overview in the ticket as the reference for those values. She then schedules a test in a development environment before any production traffic switches over.